A health economist wants to compare a plan's Medicaid billing with a claims benchmark and expects to download one as easily as the public drug files.

The benchmark he has in mind is T-MSIS TAF, and it is not public. REFERENCE-DATA.md, in the fraud-detection skill of Anthropic's `anthropics/healthcare` repository, lists T-MSIS TAF as the Medicaid claims benchmark and marks it as DUA-gated via ResDAC. Access requires a DUA (data use agreement) arranged through ResDAC, so there is no open URL to fetch. The document gives no detector for it in its table of Medicaid pharmacy and utilization datasets.

One related resource is open to him. The document says that DQ Atlas, which provides quality metrics, is public. He can consult DQ Atlas without that gate, but for the claims benchmark itself he has to go through ResDAC.